The shape of `agent_with_overrides`, the object that tailors an agent to one Claude Managed Agents session, has four parts. `"type"` is set to `"agent_with_overrides"`. `id` identifies the agent. `version` is optional and defaults to the agent's latest version. The rest is any combination of `model`, `system`, `tools`, `mcp_servers` and `skills`. Here a Python SDK caller pins the version and overrides two fields:

```python
session = client.beta.sessions.create(
    agent={
        "type": "agent_with_overrides",
        "id": agent.id,
        "version": agent.version,
        "system": "You review pull requests.",
        "skills": [],
    },
    environment_id=environment_id,
)
```